A dental supply distributor wants to know how much her customers owe in total. The report she pulled shows only the ten biggest accounts, and she is about to add them up and call that the answer.

The "Absent is not zero" file in Anthropic's Small Business plugin for Claude warns against this. A constrained or paginated call, meaning a request limited to some records or one page of results, "describes its own slice, never the whole." The file says totals should come from something unconstrained, such as a balance-sheet line or a full count, or else be labelled as partial. A top-N summary should never be presented as a book total.

Its own example shows the cost: an aging report truncated to the top 10 gave USD 25,907, while the real figure was USD 37,055 and the only 91-day debt was missing.